**Setting my own compaction threshold**

*I'm new to this. I'd like the Claude API to summarize my chat at around 100k tokens rather than whatever the default is. What does that request look like in Python?*

The feature is threshold compaction, in beta. On the Messages API it starts at 150,000 input tokens by default, and a `trigger` object inside the `compact_20260112` edit moves that point:

```python
client = anthropic.Anthropic()
messages = [{"role": "user", "content": "Help me plan a data pipeline"}]

response = client.beta.messages.create(
    betas=["compact-2026-01-12"],
    model="claude-opus-5-6",
    max_tokens=16000,
    messages=messages,
    context_management={
        "edits": [
            {
                "type": "compact_20260112",
                "trigger": {"type": "input_tokens", "value": 100000},
            }
        ]
    },
)
```

Note the call goes through `client.beta.messages.create` and carries the `compact-2026-01-12` beta. The trigger's `type` is `"input_tokens"` and its `value` is the token count, here 100000, at which the API writes a summary of the conversation.